A revenue operations analyst at a staffing company wonders how a monthly activity report for forty reps gets its totals. He assumes Claude reads every logged action one page at a time and adds them up.

The manager-report skill in the Common Room plugin, part of Anthropic's knowledge-work-plugins repository, works another way. Its answers come from the `commonroom_query_analytics` tool, which does the totalling on the server, so one call returns a small table. The skill's instruction to Claude is direct: "Never page through action rows to count things yourself."

For the analyst's report, Claude asks the tool for metrics such as `contactsResearched` or `tasksMarkedDone` grouped by `["rep"]` and reads the totals from the table that comes back. A trend works the same way, with one call grouped by `["week"]` or `["month"]` instead of one call per period.